**Q: I'm a Ruby dev and want to follow the Model Context Protocol "Build an MCP client" tutorial. What am I building, and what do I need installed first?**

The Ruby version of that tutorial has you build an LLM-powered chatbot client that connects to MCP (Model Context Protocol) servers. Three things are required before you start:

- A computer running macOS, Windows or Linux.
- Ruby 3.2.0 or higher. That minimum comes from the Anthropic Ruby SDK, which the client uses to talk to Claude.
- An Anthropic API key.

If your machine has a Ruby older than 3.2.0, upgrade it before going further, since it won't meet the Anthropic SDK's requirement.